After moving a settings change to just after the history gets summarized, the owner of a grant-application screener sees sessions cost less than when nothing changed at all, and credits better cache reuse.

Anthropic's August 2026 triage-agent test on Claude Sonnet 5, with the Claude API's 5-minute prompt cache, suggests a different reading. One arm switched effort and added a tool on the first request after the first compaction, the step that summarizes older context. It cost $0.75 USD per session against $0.81 USD for the arm with no changes. Caching did not produce that difference: the two arms' cache re-write costs were within $0.01 USD.

The changed arm ran at low effort until the switch, and two no-change sessions compacted a second time near the end. Timing changes at that boundary avoids the re-write penalty, so budget it as neutral for caching and not as a further discount.